Server-Sent Events (SSE) are the mechanism behind streaming in the Anthropic Python SDK. Adding `stream=True` to `client.messages.create(...)` returns a stream of events, each with a `type`, that a plain `for` loop reads. On `AsyncAnthropic` the interface is identical, apart from `await` on the call and `async for event in stream` for the loop.

```python
from anthropic import Anthropic

client = Anthropic()

stream = client.messages.create(
    max_tokens=1024,
    messages=[{"role": "user", "content": "Write a haiku about rain."}],
    model="claude-opus-5-6",
    stream=True,
)
for event in stream:
    print(event.type)
```